A museum-tour company has two Claude features and wants limits on both. One writes exhibit captions through single API calls. The other researches artworks in long sessions on Claude Managed Agents. The developer hoped that one setting would cover everything.

Claude Platform offers two separate controls with different jobs. `max_tokens` caps the length of one response, so it applies to each caption request. A session budget caps what one Claude Managed Agents session can spend, so it applies to each research session. The first is about response length and the second is about dollars per session, so each is set where it applies.

Behind both sits a workspace spend limit, which is the final backstop. The company should set `max_tokens` on the caption calls, a session budget on the research sessions, and a workspace spend limit as well.